# Design note: Workspace settings that cannot be undone

When a team plans Workspaces with the Claude API's beta Create Workspace endpoint (`POST /v1/organizations/workspaces`), a few settings deserve review before the request goes out, because they are permanent or may force a new Workspace.

**Storage region.** `data_residency.workspace_geo` names the geographic region where workspace data is stored. It cannot be changed once the Workspace exists. The only accepted value is `"us"`, and omitting the field gives the same result.

**Encryption key.** `external_key_id` identifies a customer-managed encryption key (CMEK) configuration made with the External Keys API, and the Workspace's stored data is encrypted with that key. The organization must have CMEK enabled. Because the field is write-once, an attached key stays attached, with no detaching and no replacing. This does not block rotation: rotate the underlying key in your cloud KMS, and the `external_key_id` on the Workspace keeps its value.

**User profile.** `user_profile_id` attaches a user profile to the Workspace. From then on, every inference request through the Workspace must name that profile, and the API rejects any request that names no profile or a different one. The profile cannot be replaced or removed from the Workspace later. It also cannot be deleted until every Workspace that has it is archived.

**Safeguards storage.** `inference_data_privacy.safeguards_storage`, which needs `efs-2026-10-01` in the `anthropic-beta` header, sets where the data retained by Anthropic's safeguards systems goes. Some existing Workspaces may be unable to change it to `external`, the type that points to the organization's External Storage. In that case, create a new Workspace with that storage.